A site reliability engineer named Hana has been copying alert text into a private note, researching it alone, then pasting her conclusions back into Slack an hour later. Her teammates never see the work while it happens, and she is unsure where a request to Claude should even go.

With Claude Tag, a monitor-watch prompt is simply a Slack message that mentions `@Claude`. Hana pastes it in the channel that receives the alerts. Claude then checks the connected dashboards or investigates the alert, posts progress in that thread, and puts the findings in the same thread.

For one alert, she replies in its thread:

```text
@Claude investigate this alert: when it started, what changed around then, and what you'd look at first. Post findings here.
```

The channel must have a Monitoring connection such as Datadog, Sentry or PagerDuty.